Spreading `runner.params` into a new `client.beta.messages.toolRunner` call is how a retry is built in the Claude TypeScript SDK's beta tool runner. A runner that has been consumed cannot be iterated a second time, so the variable is declared with `let` and reassigned. The property carries the conversation so far. The failed turn was never appended to it, and tool calls that already completed are not run again.

```typescript
let runner = client.beta.messages.toolRunner({
  model: "claude-opus-5-6",
  max_tokens: 64000,
  tools,
  messages,
  stream: true,
});
// after a failed iteration:
runner = client.beta.messages.toolRunner({ ...runner.params });
```